**Personal connectors in a Claude Tag channel**

Personal connectors are a user's own claude.ai connectors, and Claude Tag can draw on them inside a Slack channel. Two conditions apply: the task must be one that the user handed to Claude, and the user must first allow it. Apart from this option, Claude Tag works in channels with its own service accounts, which an organization Owner provisions.